Every incoming message in a museum's audio-guide chatbot goes to Claude Opus 5, because the model ID is a constant in the request builder. When Claude Opus 5 declines a visitor's question, the bot gets a reply from Claude Opus 4.8. The visitor's next message then goes straight back to Claude Opus 5, so one chat alternates between two models.

Claude Platform's rule for turns that follow a refusal and a fallback is short: keep the conversation on whichever model gave the answer. Here that means Claude Opus 4.8 (`claude-opus-4-8`), the only permitted fallback model for Claude Opus 5, handles the visitor's follow-ups.

How the bot follows the rule depends on how it falls back. Server-side fallback applies it through sticky routing, and client-side fallback applies it through its fallback state. A retry written by hand has to keep sending the answering model's ID in `model`.